**Vendor rejects my key from the agent, yet the same key works on my laptop. Their API wants it in the POST form data.**

The form data is the likely cause. In Claude Managed Agents (beta), an `environment_variable` vault credential appears in the sandbox as a placeholder, and the real secret replaces it only in locations that `injection_location` enables. If yours is header-only, which is how the Claude Console creates credentials unless you enable body injection in its form, a placeholder in the body passes through literally. The vendor receives that string and answers with its own authentication error.

Turn on body substitution by updating the credential with:

```json
{"injection_location": {"body": true}}
```

Updates merge field by field, so `header` keeps its current value.